**Using Canopy by keyboard, screen reader or zoom**

Someone working from a keyboard should be able to reach the whole app and see a 2px ring on whichever interactive element has focus. Screen reader users get ARIA labels on all controls, people who enlarge text get font scaling up to 200% zoom, and the `prefers-reduced-motion` setting is respected. Text contrast has a floor of 4.5:1, the WCAG AA minimum. All of these are requirements in the build plan for the JIRA-like app Canopy, stored as `prompts/canopy/BUILD_PLAN.md` in Anthropic's archived `riv2025-long-horizon-coding-agent-demo` repository.